A manufacturer's support engineer, Oleg, has thousands of pages of equipment manuals. Today he searches them himself and pastes the relevant passages into a prompt before asking Claude a question. He wants software to find those passages for him.

Fetching relevant text for a model to answer from is called Retrieval Augmented Generation, or RAG, and the Claude Academy course "Claude on Google Cloud" has a module by that name. It starts with an introduction, then covers text chunking strategies and text embeddings. "The full RAG flow" and "Implementing the RAG flow" take the subject from overview to implementation. The remaining lessons are BM25 lexical search, a multi-index RAG pipeline, reranking results and contextual retrieval. Oleg can work through them in that order and then take the module's quiz.